A freelance translator pays for Claude on her own. A friend at a large firm told her that Claude picks up where their team left off, and she asks whether individual subscribers ever got the same thing.

On October 23, 2025, Anthropic announced that memory was rolling out to Pro and Max plan users, following the September 11, 2025 start on Team and Enterprise plans. These users get what Team and Enterprise users have: project-scoped memory, meaning each project has its own separate memory; full control to view and edit what Claude remembers; and Incognito chat for conversations that don't save to memory. She enables it in Settings. On plan names, an editor's note on Anthropic's post "Bringing memory to Claude" says that mentions of Max from before October 30, 2026 include what are now the Max and Ultra plans.